**Q: `gh pr` and `gh issue` return 403 in a Claude Code cloud session. Workaround?**

Switch to GitHub's REST API. Those `gh` subcommands use GraphQL, and the GitHub proxy that carries GitHub operations in Anthropic-hosted cloud environments rejects requests to GitHub's GraphQL endpoint. The 403 message starts with `GitHub GraphQL is not available from Claude Code sessions`, and it names the REST fallback:

```text
gh api repos/{owner}/{repo}/...
```

Fill in the owner, the repository and the rest of the REST path for what you need. Any other `gh` subcommand that relies on GraphQL receives the same 403, as does a direct request to the GraphQL endpoint. The proxy serves API requests for repositories attached to the session, so aim the REST call at one of those.